The Claude Cookbook notebook "Latency Optimization on the Claude API" requires an Anthropic API key for calling the Claude API and Python 3.11 or later. It depends on four packages: `anthropic` (the Python SDK, version 2.2.0 or later), `matplotlib`, `numpy`, and `python-dotenv`. One notebook cell installs them all:

```python
%pip install --upgrade "anthropic>=2.2.0" matplotlib numpy python-dotenv
```